A bicycle retailer's engineer plans to install the link between claude.ai and the repair-booking MCP server on Thursday. The Owner is only free on Monday to make the credential that lets the installer register its certificate authority (CA).

That credential is the setup token of an MCP tunnel in Claude Enterprise, and its default lifetime is too short for this schedule. It expires after 1 day unless the Owner selects 7 days under **Expires in**. The Owner goes to **Setup tokens**, clicks **Create setup token**, enters a name, selects 7 days, and copies the token, which is shown once.

Whoever holds a setup token can add or revoke a CA on the tunnel. If the engineer uses their own certificates, meaning their own server certificate or their own CA, the Owner skips this step entirely.